Locking down a status line script is not sufficient in Claude Desktop on 3P, because the interpreter that executes it goes unchecked by Claude and can load code from the user's folders. Administrators should make sure users cannot modify the interpreter listed on the `#!` line. They should also either launch Python in isolated form, as in `#!/usr/bin/python3 -I`, or ship a compiled program. These precautions apply to the file set as `command` in `sessionStatusLine` (since version 4.4212.0).